"How NRI picks models with business-task benchmarks: A continuous eval loop for enterprise adoption" is a session at Code w/ Claude 2026. Its speaker is Yuki Kitamura, General Manager, who shares NRI's evaluation-first approach. The material includes frameworks for evaluation-driven design in the agentic era.